The help bot at a coworking space has a prompt that consists only of pasted how-to articles followed by the member's question. Nothing in it says who Claude is or what the articles are for, and the developer wants a sound order to rebuild it in.

Anthropic's IT support prompt for retrieval, the technique of grounding Claude's replies in a fixed information set, offers a three-part opening. It begins with a role tied to the knowledge base: "You're our IT Support AI that draws on knowledge base data". The entries come second. Third is the rule "When helping users, always check the knowledge base first." Adapted for the coworking space:

```text
You're our Member Support AI that draws on knowledge base data. Here are entries from your knowledge base:

<kb>
  <entry>
    <id>1</id>
    <title>Book a meeting room</title>
    <content>1. Open the member portal
2. Pick a room and a time</content>
  </entry>
</kb>

When helping users, always check the knowledge base first.
```